**New to Kubernetes RBAC here. Does cma-dispatcher need to touch pods directly, and what does the empty `""` group mean?**

The empty string `""` is the core Kubernetes API group, which is where `pods` live. On the claim path (`-claim-mode sandbox_claim`), the namespaced Role for cma-dispatcher needs three verbs on `pods` in that group: get, list and watch.

All three are read verbs, and the claim path's Role includes no create, patch or delete on pods. cma-dispatcher, which hands each session of a CMA environment a sandbox pod through Kubernetes Agent Sandbox, writes to SandboxClaims and Sandboxes instead. The watch verb matters in particular, since watching pods is how the dispatcher sees that a sandbox's `worker` container has exited.